The Chief of Staff Agent is a breakout exercise in Anthropic's agent-sdk-workshop repository, kept in the folder `02-breakouts/chief-of-staff`. Participants build an agent with three jobs: managing an executive's calendar, preparing briefings for meetings, and drafting communications. The workshop describes this as the kind of workflow automation that lets one senior person operate at the leverage of three.